**What can my listener actually do to a message in the Claude Agent SDK email-agent demo? I'd like to archive newsletters and unstar a few things.**

Both are covered. Listeners in the email-agent demo (`anthropics/claude-agent-sdk-demos`) are TypeScript files whose handler receives a `ListenerContext`, and that interface lists seven email operations:

```typescript
archiveEmail(emailId: string): Promise<void>
starEmail(emailId: string): Promise<void>
unstarEmail(emailId: string): Promise<void>
markAsRead(emailId: string): Promise<void>
markAsUnread(emailId: string): Promise<void>
addLabel(emailId: string, label: string): Promise<void>
removeLabel(emailId: string, label: string): Promise<void>
```

Every argument is a string, and every method returns `Promise<void>`, so you await it and get no value back. The two label methods take the label name as a second argument, as in `await context.addLabel(email.messageId, "Finance")`.